The plans and written documentation of a mobile game studio keep falling behind what the developers actually release. The studio's producer, whose team tracks its work in Shortcut, wants one way to update both as features go out.

According to its listing in the Claude marketplace, the Shortcut plugin for Claude covers both sides. The listing says it can create and update stories, write and edit docs, plan iterations, track progress toward objectives, and search across the workspace. It gives the purpose as keeping "planning and documentation in step with the work your team is shipping." The producer could ask Claude in plain language to update a story whose work has changed, edit the doc that describes it, and then check progress toward the objective the team is working on.